Only events that happen after a client connects arrive on a Claude Managed Agents (beta) session's event stream; earlier ones are not delivered on it. A client that sends its `user.message` and opens the stream afterward therefore does not receive whatever the session emitted in between. Reversing the two steps closes that window. With the TypeScript SDK, call `client.beta.sessions.events.stream(session.id)` and then, while that stream is live, call `client.beta.sessions.events.send`. This order is called the stream-first pattern.